**On Tuesday I told Claude a preference, and on Thursday, in a totally new chat, it followed it without being reminded. Did I retrain the model or something?**

What you saw is written memory, and it is separate from training. In one conversation Claude writes a note, and in a later conversation that note is inserted into context before your first message.

So on Tuesday Claude wrote your preference down. On Thursday it didn't have Tuesday's full context, but the note was already there when you started typing. That is how Claude can remember a stated preference in a brand new session.

Written memory is distinct from parametric memory, the built-in knowledge stored in the model's weights. A memory note arrives as part of the context.